Per-turn effort variation on the Claude API, in which routine user turns get a lower effort setting and hard ones a higher setting, needs a decision-maker. Where the application already knows the task type, that knowledge can select the level. Otherwise a classifier can make the call, and both its own cost and its mistakes count against the saving. Because the technique trades capability for cost, it should be validated on the project's eval like any other tradeoff.